**Q: Since `resources().list(...)` takes the session ID, I passed `session.id()` as the first argument to `resources().update(...)` too. Is that correct for Claude Managed Agents in Java, and which package has the params class?**

The two calls differ. For `client.beta().sessions().resources().update(...)` in the Anthropic Java SDK, argument one is the resource ID of the mounted GitHub repository. The session ID belongs inside the params object, set with `.sessionId(...)`. Import `ResourceUpdateParams` from `com.anthropic.models.beta.sessions.resources`.

```java
import com.anthropic.models.beta.sessions.resources.ResourceUpdateParams;

client.beta().sessions().resources().update(repoResourceId, ResourceUpdateParams.builder()
    .sessionId(session.id())
    .authorizationToken("ghp_your_new_github_token")
    .build());
```

Here `repoResourceId` comes from listing the session's resources and calling `.asGitHubRepository().id()` on the repository's entry. The example rotates that repository's GitHub token.